**Get Plugin Usage: making the request**

Get Plugin Usage is the Claude API endpoint that reports per-plugin install and invocation usage for an organization. It is a `GET` request to `/v1/organizations/analytics/plugins` on `api.anthropic.com`:

```bash
curl https://api.anthropic.com/v1/organizations/analytics/plugins \
    -H 'anthropic-version: 2026-10-21' \
    -H "Authorization: Bearer $ANTHROPIC_API_KEY"
```

The API key, sent as a bearer token in the `Authorization` header, must carry the `read:analytics` scope. The `anthropic-version` header, set to `2026-10-21` in this call, is optional for the endpoint.